**Q: How much time does Anthropic say Agent Skills save?**

Anthropic's on-demand webinar "Agent Skills: Transform Claude from Assistant to Specialized Agent" claims that tasks taking hours can become 3-minute workflows. Its wording is: "Transform tasks that take hours into 3-minute workflows by encoding your organization's expertise into reusable Skills." The claim is aimed at repetitive work, and the method it depends on is capturing an organization's expertise and unique workflows in Skills that Claude can use again. The 3-minute figure is the webinar's own claim about what Agent Skills can do for such tasks.